**Actions that still prompt for confirmation**

Downloads, deletions, and sharing changes are examples of sensitive actions that bring up a confirmation request even when the user has chosen the "Act without asking" mode. Anthropic's product guide states this about Claude Cowork. The mode is part of the Claude Cowork permissions model, and a user's preferred setting can be changed chat by chat or in settings. The guide recommends reviewing it on first use.